Weigh two consequences before leaving the relay hostnames of a Claude Enterprise MCP tunnel under TLS interception. Your forward proxy gains visibility of the connect token and the setup token, along with the ability to issue its own requests to your MCP servers. It must also meet extra WebSocket requirements for `elm.relay.anthropic.com` and `maple.relay.anthropic.com`. Both follow from choosing to inspect all connections; the other available choice is to exempt the tunnel client.